As long as any session refers to a Claude Managed Agents environment, that environment cannot be deleted. Archiving is the operation that leaves existing sessions running and makes the environment read-only; deletion applies once no session points to it. When that condition is met, Go code removes the environment with the Anthropic SDK's beta method `Environments.Delete`:

```go
// only if no sessions reference this environment
_, err = client.Beta.Environments.Delete(ctx, environment.ID, anthropic.BetaEnvironmentDeleteParams{})
```